The Trello connector on Claude can give a user a clear view of what is on their plate and help schedule time to get those things done. For this use, the connector's Claude marketplace listing offers the example prompt "Show me any Trello cards due this week and book focus time on my calendar to get them done." The request combines two steps: showing the cards that are due, then booking time for them.